A single command, run once per AWS account, clears the setup problem seen most often on Claude Platform on AWS:

```bash
aws iam enable-outbound-web-identity-federation
```

It switches on outbound web identity federation, an AWS STS capability that the service depends on. An account that skips this step gets the same reply to all of its requests: `"Outbound web identity federation is disabled for your account"`.